**Collecting a spreadsheet that Claude built in the sandbox**

Retrieving a workbook made with the Claude API code execution tool depends on where the command leaves it. Only files at the top level of the per-call output directory, `$OUTPUT_DIR`, are captured, so prompt Claude to copy the file there and list the directory in the same command:

```bash
python /tmp/build_budget.py && cp /tmp/budget.xlsx "$OUTPUT_DIR/" && ls "$OUTPUT_DIR"
```

The application then downloads the workbook with the Files API, using the `file_id` from the matching entry in the `content` list of the `bash_code_execution_result`.